A bootcamp instructor has read about running an AI coding assistant inside safe boundaries and wants to show students the first concrete step, both on their own computers and in a browser. Anthropic's October 8, 2025 article on Claude Code gave two starting points. For the sandboxed bash tool, which lets Claude run commands within user-defined filesystem and network limits, the article said to run:

```
claude --sandbox
```

It pointed to Anthropic's docs for configuring that sandbox. For Claude Code on the web, which runs each session in an isolated sandbox in the cloud, the article said to go to claude.com/code. Anthropic presented both tools as substantial improvements in security and productivity for developers using Claude in their engineering work.